To track token usage while a Claude API response is streaming, watch for the event that reports message-level updates. Among the stream's event types, the one to read for usage is `message_delta`. With the Anthropic TypeScript SDK, it can be picked out of the event loop by its `type`:

```typescript
// stream comes from client.messages.stream(...)
for await (const event of stream) {
  if (event.type === "message_delta") {
    console.log(event.usage);
  }
}
```

Its `usage` object includes the `output_tokens` count.